When a test suite or legacy program connects to a database or service that is neither local nor throwaway, Claude is told to halt and ask which environment to use, having read the configuration before running anything. The same instructions rule out writing in `legacy/`, approving or ticking items that belong to a person, and raising a verdict by editing built code, tests, outputs or results by hand. They come from `modernize-verify`, the command in Claude Code's code-modernization plugin that checks new code against old.